Hana, a graduate student, clicked the button to get a copy of her Claude chats and nothing downloaded. She checks her university inbox, finds no message, and suspects the request failed.

A Claude data export doesn't download at the moment of the click. Generating it can take a short while, and when processing is done, Claude sends a download link by email. That email goes to the address associated with the Claude account. Hana signed up with her personal address, so that is the inbox to watch.

When the message arrives, she must be signed in to that Claude account for the link to deliver her data. If she opens it in a browser where she isn't signed in, she needs to sign in to that account first.